Lena maintains a scheduling bot for an equipment rental shop, built on the Claude API. A clerk asks it when a generator rented today for 137 days is due back, then counts on a paper calendar to check, because a long rental once came back with the wrong date.

Date arithmetic is a known weak spot. Claude Academy's "Building with the Claude API" course notes that Claude doesn't always handle time-based addition well, especially when looking many days into the future. Its remedy is a custom tool, a capability that the developer builds and makes available to Claude. The course names this one "add duration to date time," and its purpose is to give Claude a reliable way to do the addition. If Lena builds that tool, the due date for the 137-day rental comes from the tool's calculation instead of from Claude's own addition.